**Q: I just edited a file in Anthropic's claude-quickstarts repo and noticed a copyright notice on it. A teammate told me that means I have to log the change in the changelog for that subdirectory. Is that true?**

Your teammate is right. Under its "Legal" heading, the CLAUDE.md development guide for anthropics/claude-quickstarts says that when changes are made to files that have a copyright notice, they must be added to that subdirectory's CHANGELOG.md file. The trigger is the copyright notice on the file you changed, and the place to record it is the CHANGELOG.md of the subdirectory where the file lives. Since your file carries a notice, add your change there.